**pdf2image and pytesseract for scanned PDFs**

`pdf2image` and `pytesseract` are the two Python packages that the `pdf` skill of the research-agent demo in anthropics/claude-agent-sdk-demos uses to read scanned PDFs by OCR (optical character recognition). `convert_from_path` from `pdf2image` turns the PDF into page images, and `pytesseract.image_to_string(image)` reads the text of each image. Both packages must be installed with `pip install pytesseract pdf2image`.

```python
# Requires: pip install pytesseract pdf2image
import pytesseract
from pdf2image import convert_from_path

# Convert PDF to images
images = convert_from_path('scanned.pdf')

# OCR each page
text = ""
for i, image in enumerate(images):
    text += f"Page {i+1}:\n"
    text += pytesseract.image_to_string(image)
    text += "\n\n"

print(text)
```